Lukas maintains an open-source calendar library on GitHub in his spare time. His proposed changes often fail an automated check for a small reason, and even after they pass, they sit waiting until he remembers to merge them.

Two options in Claude Code on desktop, announced by Anthropic on February 20, 2026, address these separate problems for pull requests (PRs) on GitHub. With auto-fix enabled, Claude automatically attempts to fix any CI failures it detects; CI, or continuous integration, is the set of automated checks run on a PR. With auto-merge enabled, Claude also attempts to merge the PR once all checks pass. Lukas has to enable each option for it to act. Anthropic describes both as attempts, so a fix or a merge is not guaranteed in every case.